Progressive disclosure, the Claude API cost principle of sending only what a task needs and letting the model fetch the rest, is made up of techniques that each have a skip condition. Tool search with `defer_loading` pays once tool schemas run past roughly 10K tokens; below that size, the search step is overhead. Moving a reference document behind a tool should be skipped when most calls consult most of it anyway, because a document in the cached prefix is cheap.